A developer debugging a bike-rental app's fleet MCP server wants to see what Claude is sending. He captures traffic at the connector that links his network to the outside and gets nothing but unreadable bytes, so he suspects corruption.

That result is expected with MCP tunnels on Claude Platform, which are in research preview. Inner TLS, an encrypted session carried inside the tunnel, spans Anthropic's back end and the proxy, Anthropic's routing container running in his network. Two parts sit between them on the wire: the tunnel edge (Cloudflare's servers) and cloudflared (the outbound connector he captured at). Both see only ciphertext.

Inner TLS terminates at the proxy, which makes it the first place inside his network where MCP request payloads are readable. His capture point lies before that termination.